While reading through the tools of a billing integration, a data analyst looks for anything that describes the data itself, such as the conditions available for filtering and the fields that come back in a response. In the Chargebee plugin for Claude, two of the 24 listed tools are named for metadata, meaning information about the data. Both carry the `data_lookup-` prefix:

```
data_lookup-get_filter_conditions_metadata_tool
data_lookup-get_response_field_metadata_tool
```

Going by their names, the first gets metadata about filter conditions and the second gets metadata about response fields. They form the whole of the `data_lookup` group, which sits alongside the Chargebee plugin's other lookup groups for customers, products, subscriptions, payment intents and invoices.